**Q: I enabled the import wizard in Claude Desktop, but users still can't pull in history from our Claude Enterprise org. What's missing?**

Check the claude.ai side. Importing history into Claude Desktop on 3P (Claude Desktop running on a third-party inference provider) needs two settings, and both are off by default:

1. In claude.ai, an Owner or Primary Owner goes to Organization settings > Data and privacy and turns on "Allow members to export their own data."
2. In Claude Desktop, an admin turns on the import wizard.

One without the other isn't enough. There is an exception for HIPAA-ready organizations: member data export can't be turned on there, so their users can't import claude.ai chats or projects.